Hannah, a senior analyst, has three different estimates of what a retailer's stock is worth and must combine them into one figure. Pages 32-34 of the initiating-coverage skill's report template, in Anthropic's anthropics/financial-services GitHub repository, are assigned to Valuation Analysis and open with a methodology summary table. It weights DCF (discounted cash flow) analysis at 50%, trading comparables at 30% and precedent transactions at 20%. Each method shows an implied value range and a weighted value, and these combine into a weighted average price target.

```
Valuation Method            Weight    Implied Value    Weighted Value
DCF Analysis                50%       $XX - $YY        $ZZ
Trading Comparables         30%       $XX - $YY        $ZZ
Precedent Transactions      20%       $XX - $YY        $ZZ
                           ────       ─────────────    ─────────
Weighted Average Price Target         $AA - $BB        $CC
```

The repository's README states that its agents draft analyst work product for review by a qualified professional and do not make investment recommendations.